**Comparing the parts of the `/market-trends` Trend Analysis Framework**

The `/market-trends` slash command, part of the research-agent demo in Anthropic's anthropics/claude-agent-sdk-demos repository, organizes its research around a Trend Analysis Framework of seven parts. Six of them list three topics apiece, as the table shows.

| No. | Part | Topics |
|---|---|---|
| 1 | Current State of the Market | Market size and growth rate; key players and market share; recent significant events |
| 3 | Technology Trends | New technologies entering the market; technology adoption curves; disruption potential |
| 4 | Consumer/Business Behavior | Shifting preferences; new use cases; changing expectations |
| 5 | Regulatory and Policy | New regulations; policy changes; compliance requirements |
| 6 | Investment and Funding | Where money is flowing; VC trends; M&A activity |
| 7 | Expert Predictions | Analyst forecasts; industry leader opinions; conference themes |

Part 2, Emerging Trends, is missing from the table because it is built differently: it holds a set of questions to be repeated for each trend.

The tabled parts differ in what they examine. The first describes the market as it stands today. Technology Trends looks at what is arriving and how it is being adopted, while Consumer/Business Behavior turns to the preferences, uses and expectations of people and firms. Regulatory and Policy concerns the rules that apply to the industry. Investment and Funding follows capital, where VC stands for venture capital and M&A for mergers and acquisitions. Expert Predictions, the final part, collects what analysts forecast, what industry leaders think and which themes appear at conferences.